A QA automation lead starts long unattended coding runs and spends a lot of time waiting for them to finish. He has heard the new model is faster and wonders if speed alone will also lower his token count.

Anthropic said Claude Opus 5.5 generates output more than 30% faster than Claude Opus 5. The benefit is less waiting on long runs, which Anthropic flagged as worth noting as Claude works longer unattended or uninterrupted. Speed does not change the token picture, however: according to Anthropic's article on Opus 5.5 and context-heavy sessions, faster output neither raises the cache hit rate, the share of input read from cache, nor uses fewer tokens. The lead can expect less time waiting on his long runs with Opus 5.5, while token savings have to come from elsewhere.